**The inline Connect card as a lazy-auth test**

The **Connect** card is the inline sign-in prompt Claude shows in a conversation when a connector's MCP server refuses a protected tool call. It is the final check for a custom connector with lazy authentication, where sign-in waits until a tool needs the user's account. Asking Claude to list products should bring no prompt. Asking for one's orders should bring the card, and the same call completes after authentication. If the user's organization has Enterprise Managed Auth configured for the connector, a silent token exchange replaces the card.